A valuation specialist joins a project midway and wants a price target immediately, although no one has yet built the projections it would rest on.

Anthropic's initiating-coverage skill, the five-task workflow for first-time equity research reports in the anthropics/financial-services repository, does not permit that jump. It tells Claude always to verify prerequisites before starting a task. The last three tasks depend on earlier work, and the rule for them is explicit: "Never execute Tasks 3-5 without verifying required inputs exist".

The dependencies in its task selection table are:

- Task 3 (Valuation Analysis) needs the financial model from Task 2.
- Task 4 (Chart Generation) needs Tasks 1, 2 and 3 plus external data.
- Task 5 (Report Assembly) needs all previous tasks, 1-4.

For the specialist, the financial model has to exist first, so Task 2 (Financial Modeling) comes before the valuation request.